A practice assistant is naming a new file for a returning client and would like to reuse the name from an engagement that closed earlier. The matter-workspace skill in the employment-legal plugin of Anthropic's claude-for-legal repository has rules for these names, which it calls slugs. A slug is lowercase with hyphens, as in `acme-msa-2026`, `zenith-renewal` or `vendor-xyz-nda`. When someone runs `/employment-legal:matter-workspace new <slug>`, the skill tells Claude to confirm that the slug is not already present in `matters/<slug>/`, where open matters live, or in `matters/_archived/<slug>/`, where closed ones go. Because the assistant's preferred name already sits in the archive, Claude is to ask her to pick a different slug. The skill also covers the case in which a slug is reused across archived and active matters: the archived one is preserved under `_archived/<slug>/`.